**Q: Claude built me a diagram and it's close, but one step is missing and I don't follow part of it. Do I have to open a new chat and describe the whole thing again?**

You can stay in the same conversation. After Claude builds a diagram, chart, or interactive visual, you can ask follow-up questions about it and have Claude adjust it as you go. In your case, ask Claude to explain the part that's unclear, then tell it which step is missing and ask it to add that step.

This works because the visuals are generated using HTML and SVG. Building visuals in the conversation is a beta feature on Claude web and desktop.